A developer at a mapping startup has his Model Context Protocol (MCP) tool hand back a link to a status resource that clients subscribe to. One customer's app feeds that status to the model as content, and another cannot match it to the original call.

MCP proposal SEP-1686 (Tasks, created 2025-10-20) anticipated both symptoms. Servers remain free to track long-running operations with resources, but the approach rests on convention, like splitting a tool into `start_tool` and `get_tool`. Clients have no consistent way to separate ordinary resources meant for models from status-tracking resources meant for the application to poll, or to correlate a resource with its tool call.

Tasks are the standardized alternative: a protocol-level primitive queried by task ID, with no server-specific conventions to learn. SEP-1686 records the experimental `2025-11-25` feature, so he should implement from the current specification.